**We run our own sandbox. When a workflow thread needs a sandbox tool executed, where does the request show up, and how do I address the reply?**

It shows up on the primary thread's stream, which is the session-level event stream you already read in Claude Managed Agents (beta). Three kinds of calls from a dynamic workflow run's threads are routed there for your client: custom tools, tool confirmations, and sandbox tools when the sandbox is self-hosted.

The event's `session_thread_id` tells you which of the run's threads made the call. That's handy for logs, but the reply doesn't need it. Answer with the call's `tool_use_id`, or its `custom_tool_use_id` for a custom tool, and nothing more is required to match the answer to the right call.